A chat interface built on the Claude API may need to display text while it is still arriving, without hand-coding the loop that executes tools and sends their results back. The feature that covers both needs is the SDK tool runner with streaming turned on. The runner, which is in beta on every model, keeps executing tools automatically, and every pass through it hands over an iterable stream of events for that turn's response. PHP's runner can't stream at present, and Rust offers no runner at all.